The `disableSkillShellExecution` placeholder is what Claude Code substitutes for every `!` command line of a synced skill in a Cowork session on your desktop. A synced skill is one that Claude Code downloads from your claude.ai account. Apart from this replacement, its body keeps the behavior that a local skill has. The substitution isn't specific to synced skills: Claude Code does the same for every skill you supply in a desktop Cowork session.